**Q: If the Safety Cases API never lets us read a flagged message, does the response deadline stop? And is the text anywhere else?**

The deadline stands: you must respond to the Safety Case within its 7 days, however you end up investigating the message.

As for the text, check whether the workspace has a Case bucket. If it does, look there for the message's Transcript. The Safety Case file tells you where it is, in the `transcripts[].object_key` field.

When no Transcript exists, fall back on your own logs to investigate the message, and send your response inside the same 7-day window.